**Get Review Item in the Claude API's Compliance API**

Get Review Item is a beta endpoint of the Compliance API, part of the Claude API. It is called as `GET /v1/compliance/review/items/{item_id}` and returns one message that Anthropic flagged for your organization to review. The returned item includes the request that was sent to Claude and the response that came back.

```bash
curl https://api.anthropic.com/v1/compliance/review/items/$ITEM_ID \
    -H 'anthropic-version: 2026-10-21' \
    -H "Authorization: Bearer $ANTHROPIC_API_KEY"
```